**Q: I want my Claude Managed Agents coordinator (`multiagent_20261001`) to use only the workers I listed, not ones it makes up. Is `subagents: {"type": "disabled"}` the switch?**

That switch goes too far. In Managed Agents (beta), `subagents: {"type": "disabled"}` turns off the roster as well, so the coordinator loses the workers you listed along with the self-defined ones.

The narrower setting sits one level down. Set `subagents.inline_agents` to `{"type": "disabled"}`. Inline agents are the ones the coordinator defines itself, and they are enabled by default on this type. Disabling them leaves your roster in place.

One more setting matters if dynamic workflows are on, which is also the default for `multiagent_20261001`: disable `workflows.inline_agents` the same way and list your workers in `workflows.predefined_agents`.